**Q: No notifications from Claude Tag since it started my long task. Shouldn't I get pinged as it makes progress?**

Not by default. For a longer task, Claude Tag keeps its progress checklist in a single message and edits that message in place as it works. Those edits don't send a notification, so progress can happen without you being alerted.

There are two ways to stay informed. You can open the thread and look for items ticked off since your last visit. You can also say in your request that you want a message at the bigger decision points, and Claude will then post one in the thread.